A sales operations analyst is writing an internal note on a data plugin that his team may add to Claude. His manager has asked for the exact inventory of what it exposes, by name.

For Phoenix by HG Insights, a B2B data intelligence and analytics plugin, the Claude marketplace listing gives 15 tools:

- `company_technographic`
- `company_firmographic`
- `company_search`
- `company_intent`
- `company_spend`
- `company_cloud_spend`
- `company_contracts`
- `company_fai`
- `company_operating_signals`
- `company_install_time_series`
- `company_gov_opportunities`
- `company_gov_relationships`
- `contact_search`
- `contact_enrich`
- `web_search`

The first two names match the data types that the listing says Phoenix gives Claude: technographic data, about the technologies that companies use, and firmographic data, about company profiles. The analyst can copy the list into his note as it stands.